`client.messages().create()` is the ordinary Messages API call in the Anthropic Rust SDK, and it also sends messages that reference a file uploaded through the Files API. It takes parameters built by `MessageCreateParams::new`. Calling `.text()` on the awaited result gives the reply text. Below, `question` is a user message containing the file reference, and the model is `claude-opus-5-6`.

```rust
let params = MessageCreateParams::new("claude-opus-5-6", [question], 16000);
println!("{}", client.messages().create(params).await?.text());
```